**Q: Can I put a hard spending limit on a Claude Managed Agents session? If it hits the limit, is the session gone for good?**

You can, and the session survives. In Claude Managed Agents (beta), set `budget` when you create the session to give it a hard dollar cap. The amount is expressed in cents, so "500" means $5.

When spend reaches the cap, the session pauses with `budget_reached`. From there, changing the budget or removing it lets the session resume. Agents that run on a cron schedule through scheduled deployments have a counterpart feature called deployment budgets.